**The `PreToolUse` and `PostToolUse` hook events**

`PreToolUse` and `PostToolUse` are the hook events around a tool call in the Claude Agent SDK. Hooks are functions that the SDK calls on lifecycle events. `PreToolUse` fires before a tool runs, and it is commonly used to block dangerous operations or validate inputs. `PostToolUse` fires after a tool returns, and its typical jobs are transforming results and triggering side effects.